**Q: Once I install privacy-legal, will reg-gap-analysis alert me whenever a law changes?**

It won't. The reg-gap-analysis skill in Anthropic's claude-for-legal repository is the manual version of the analysis. It doesn't track regulatory changes proactively and runs only when pointed at a change, for example:

```
/privacy-legal:reg-gap-analysis "Colorado Privacy Act"
```

Proactive monitoring belongs to the regulatory-legal plugin, which, if installed, watches feeds and triggers this analysis automatically when something changes.

The skill does take input from elsewhere in privacy-legal. When PIA generation (producing privacy impact assessments) flags privacy policy inconsistencies, those feed into the gap analysis as known gaps.